**A 400 when updating a Claude Tag Bundle, and which update wins**

A 400 response to an update of a Claude Tag Bundle can mean that the Bundle is one of those managed in claude.ai, since updating any such Bundle through the API returns 400. As for two competing updates, the later of the two is the one that takes effect. Both behaviors apply to three endpoints of Anthropic's beta Organization API: Update Bundle (`POST /v1/organizations/claude_tag/bundles/{bundle_id}`), Update Bundle Plugins (the same path plus `/plugins`), and Update Bundle Repositories (the same path plus `/repositories`).